**Can I narrow a `gatewayInternalNetworks` block with a drop-in file?**

*Our `managed-settings.json` declares a wide block for the Claude apps gateway. I planned to add a smaller subnet in `managed-settings.d/` to override it.*

A drop-in doesn't override the entry. Blocks from `managed-settings.json` and its `managed-settings.d/` files combine into one list, so your subnet would overlap the wide block and `/login` would refuse the overlap. Replace the original entry instead.

Claude Code v2.1.268 or later validates this managed setting, which lists the public IPv4 blocks your internal network uses, at `/login` before it contacts any gateway. The format and size rules apply to the combined list:

- Each entry is an IPv4 block written as its first address and a prefix from `/8` to `/32`.
- The list holds at most four blocks.
- No two blocks overlap.